Privacy by design, a grounding in trusted macro intelligence and readiness for institutional AI deployments are the three qualities that one Claude marketplace listing claims for its macroeconomic data plugin. The same page opens with the line "Spend your time on the analysis, not on finding the data". Both the tagline and the three claims belong to the listing for Macrobond Assist.